**Q: The native module in Zoom's React Native Meeting SDK is Swift on iOS and Kotlin on Android, isn't it?**

No. The Zoom plugin's React Native Meeting SDK architecture notes, in the anthropics/knowledge-work-plugins repository, give Objective-C for iOS and Java for Android. The module is named `RNZoomSDK`, and it forms the native module layer, the third of four layers the notes list. Above it are the JS API layer (`@zoom/meetingsdk-react-native`) and the context/hook layer (`ZoomSDKProvider` and `useZoom`). Below it is the Zoom native SDK layer, which is MobileRTC on iOS and ZoomSDK on Android. One module name, `RNZoomSDK`, covers both platforms, with a different language on each.